**Converting an instrument CSV to ASM with allotropy**

Turning an instrument file into Allotrope Simple Model (ASM) data takes two imports and one call in Python. The call names the file and the vendor, here `Vendor.BECKMAN_VI_CELL_BLU`:

```python
from allotropy.parser_factory import Vendor
from allotropy.to_allotrope import allotrope_from_file

asm = allotrope_from_file("instrument_data.csv", Vendor.BECKMAN_VI_CELL_BLU)
```

The requirements must be installed first:

```bash
pip install allotropy pandas openpyxl pdfplumber --break-system-packages
```

This install command and conversion code form the quick start of the `instrument-data-to-allotrope` skill, which Anthropic ships in the bio-research plugin of anthropics/knowledge-work-plugins.